**Q: I like Claude's help, but I worry my writing will stop reflecting my own thinking. How do I keep the balance?**

One approach from Claude Academy's AI Fluency for Scientists course (beta) is to write each paragraph yourself and bring Claude in afterward. Write your introduction, share it with Claude, and say:

```
Edit this for clarity.
```

For the next paragraph, write it on your own again, share it, and ask Claude to look for improvements:

```
I want this paragraph to be the best that it can possibly be. What are three things I may not be considering that would help me get there?
```

To finish the piece, continue one paragraph at a time.